**Blast Radius: when a command is refused without Cancel**

Blast Radius, a mod for Claude Code, holds risky shell commands such as `git reset --hard` until the user presses Proceed or Cancel. Besides Cancel, two user-side situations end in refusal. If nobody answers within 10 minutes, the held command is refused. Interrupting the turn with Esc has the same result, so in neither case does the command run.